**Tracking a change to a custom skill without changing its identity**

A team that extends a custom skill for Claude needs a record of the change while the skill remains the same skill. In the Claude Cookbook example, a Financial Analyzer skill began with benchmarks for four industries: tech, retail, financial and manufacturing. Healthcare benchmarks were then added and uploaded. The skill kept the ID it was given originally, and the healthcare update got a separate identifier marking that change. Creating a new skill version produces this result: one constant skill ID, plus a distinct version ID for the update.